The Claude Enterprise Analytics API reports engagement, adoption, and cost data across Claude products, including Claude Code, for Claude Enterprise organizations. One known limitation concerns Amazon Bedrock: when an organization uses Claude Code through Amazon Bedrock, the API returns no Claude Code activity for that usage. A report built on this API will not reflect the work that developers do over that route.